**`downloads.claude.ai` as Claude Code's release location**

`downloads.claude.ai` became the host for Claude Code releases in version 2.1.116. Both Claude Code itself and its installer switched to it, leaving the earlier Google Cloud Storage location on `storage.googleapis.com`. The new address comes first below, and the one it replaced comes second:

```
https://downloads.claude.ai/claude-code-releases
https://storage.googleapis.com/claude-code-dist-86c565f3-f756-42ad-8dfa-d59b1c096819/claude-code-releases
```